# Decision Guide: Placing `cache_control` in a Claude Messages API Request

A developer writing raw JSON for the Claude Messages API has two choices to make about prompt caching: where the `cache_control` marker goes, and whether to ask for a one-hour lifetime.

**Mark a block by hand when you want to choose the spot.** The placement rule is that the marker sits on the last block of the stable prefix, meaning the leading content that repeats unchanged across requests. A typical case is a large shared system prompt followed by a different user message each time. Write `system` as an array of text blocks and attach the marker to the shared block:

```json
{
  "model": "claude-opus-5-6",
  "max_tokens": 16000,
  "system": [
    {"type": "text", "text": "<large shared prompt...>", "cache_control": {"type": "ephemeral"}}
  ],
  "messages": [{"role": "user", "content": "Summarize the key points"}]
}
```

**Use the top-level field when automatic placement suits the request.** A `"cache_control"` key set directly on the request body, at the same level as `model` and `messages`, is placed for you on the last cacheable block. No individual block has to be edited. The deciding question is whether the last cacheable block is also where the stable prefix ends. If the stable content ends earlier, marking that earlier block by hand follows the placement rule.

**Add a TTL when the entry should last an hour.** TTL stands for time to live. A one-hour value is written as `"ttl": "1h"` within the marker, which becomes `"cache_control": {"type": "ephemeral", "ttl": "1h"}`.

| Need | Setting |
|---|---|
| Exact position | `cache_control` on the stable prefix's last block |
| Automatic position | Top-level `cache_control` |
| One-hour lifetime | `"ttl": "1h"` inside the marker |